`CLAUDE_CODE_SUBAGENT_EFFORT` is an environment variable that Claude Code consults third when a subagent has no `effort` field or parameter. Such a subagent runs at the first of these that applies:

1. The level in `CLAUDE_CODE_EFFORT_LEVEL`, if set
2. The `effort` set for the subagent that spawned it, or a level set only for the current turn, such as a skill's `effort`
3. The level in `CLAUDE_CODE_SUBAGENT_EFFORT`, if set

This order covers subagents other than forks, forked skills, and teammates in agent teams.